**Putting an API key to use to test a connection**

Holding an API key is only the start of verifying a connection to the Claude API. To check the connection, the developer has to call the API with that key and then look at whether the call succeeded. This call is known as a test request, and it sits between creating the key and verifying success in the three-step connectivity check.